Changing prompts or code in a Claude-powered app with no way to score the result amounts to editing and hoping, since nothing shows whether a change helped. For that reason, iterative improvement against a score (called hill-climbing) does not begin until the developer has an eval script and a baseline number, meaning the score at the starting point. When both are missing, the right move is to pause the improvement work and create the eval through the `/claude-api build-eval` flow.